Which workspace pays when users of an iPhone or Mac app call the Claude API from their devices? With App Attest, it is the single workspace that the developer selected when registering the app in the Claude Console, and that choice is fixed from then on. Before committing, the developer should check the workspace's Anthropic Human Review status: if it is turned off, App Attest won't work there. The selection is made in the **Workspace** dropdown menu during creation of the app integration.